**Asking an MCP server to stop a running task**

A client that no longer wants a long-running operation, such as a CI pipeline started through a Model Context Protocol (MCP) tool call, can tell the server so at any moment. The server confirms that it received the wish to cancel, yet it may keep working, because the MCP Tasks extension treats cancellation as cooperative and does not oblige servers to stop. The method that carries this request is `tasks/cancel`.